The High-Volume Meeting Platform architecture in the partner-built Zoom plugin for Claude divides into three parts: a command path, a webhook ingress path and a recovery path. On the command path, requests enter at an API Gateway and pass to a Command Service. That service works with four components: an Idempotency Store, a Token Broker, the Zoom REST API and an Outbox/Queue.